A counter saved by a Claude Code mod can end up lower than the number of presses when two local sessions change it at once. Suppose both sessions read 5, both add one, and both write 6. Two presses happened, yet the stored value rose by one, because the later write replaced the earlier one. The cause is that the mod's saved storage, `$.store`, is shared by local sessions on the machine, and reading with `$.store.get` and then writing with `$.store.set` are separate steps that are not atomic together.